**Q: Our computer-use agent on Claude Fable 5.1 gets the right result, but the runs feel slow and the logs show long chains of single tool calls. What's going on?**

You're likely seeing a known tendency of Claude Fable 5.1. In computer use, custom coding agents and bash-and-editor harnesses, the next independent calls often follow from the task without anyone asking for them explicitly. In that situation the model might send them one per turn when it could have sent them together.

Correct results are what you'd expect here, since answer quality isn't affected. What you pay is overhead: each additional turn consumes tokens, needs another round trip to the API, and adds wall-clock time. A one-sentence nudge at the end of the current request, asking for all independent items in one response, addresses it.